A craft brewery trusts its agents unevenly. One summarizes forum threads from strangers about new beers. Another places hop orders with a supplier account. The developer wants to know where to draw the wall between them.

For Claude Managed Agents (beta) on Claude Models on Google Cloud (Anthropic managed), the wall is the Google Cloud project. Access there is controlled by Google Cloud IAM, and an IAM role applies to all workspaces in its project. Two workspaces inside one project therefore do not separate trust levels.

The layout is two projects. The forum summarizer runs in the first, along with any vault it uses. A vault is where Managed Agents keeps credentials. The ordering agent runs in the second, together with the vault that holds the supplier credential. Split both the workloads and the vaults by trust level; moving only the agents leaves the job half done.